Microsoft Foundry supports vision, the Claude feature for interpreting and analyzing images given as input. Access is through the Messages API, where pictures travel as `image` content blocks, and availability extends to all Claude models. The feature's status on Foundry is stable, and no dedicated image model has to be selected.